**The Worktree option for local scheduled tasks**

**Worktree** is a checkbox in the **Edit** form of a local scheduled task in Claude Code Desktop. Selecting it gives every run its own isolated Git worktree. Left unselected, which is the default, runs operate on the working directory exactly as it stands, uncommitted changes included. The option is set after the task has been created, and the checkbox is available only when the task's folder is a Git repository.